**Worked example: a founder with no regular attorney sets up the regulatory-legal plugin**

Suppose a small-business founder runs `/regulatory-legal:cold-start-interview`, the setup skill of the regulatory-legal plugin in Anthropic's claude-for-legal repository. Asked who will use the plugin, she chooses "Non-lawyer without regular attorney access."

The skill directs Claude to give her a notice once, without repeating it on later outputs. She keeps every feature: research, review, drafting and tracking. Two things change. First, results are framed as research for an attorney to review, so in place of "GREEN — sign it" she gets "here's what I found and here are the questions to ask before you sign." Second, Claude says that it will pause before steps that carry legal consequences: signing a contract, terminating someone, sending a demand, filing something, clearing a launch or responding to a regulator. At such a point it asks whether she has reviewed the step with an attorney and prepares a short brief to speed up that conversation.

The notice closes by insisting, "This isn't a disclaimer." It separates the plugin's strengths in research, organization and structure from licensed legal judgment about her specific situation, which a tool can't give, and it argues that a few hours of a lawyer's time at the right moment usually costs less than the mistake.

Because she has no regular attorney, Claude adds where to find one. The fastest start is the professional regulator's referral service, many of which offer free or low-cost initial consultations. That is the state bar in the US, the SRA/Bar Standards Board in England & Wales, the Law Society in Scotland, Northern Ireland, Ireland, Canada or Australia, or the local equivalent. Small businesses can also try local law school clinics and, in the US, SCORE mentors. Legal aid organizations are suggested for individuals.